Get effective organization settings in Anthropic's Compliance API is no use as an existence check, because its 404 Not Found is identical in four situations:

1. The organization is unknown.
2. The ID in the path is not a valid UUID.
3. The organization lies outside your parent organization's tree.
4. Your parent organization lacks access to the endpoint.

A 404 from `GET /v1/compliance/organizations/{org_uuid}/settings` thus leaves open whether the organization exists.